Keeping the first 256 of 1024 numbers and renormalizing them is a valid way to shorten a vector from Voyage AI's `voyage-code-4`, whose default output is 1024 floating-point dimensions. It works because the vector was built with representations that run from coarse to fine. The dimensions to keep are the leading ones. Embeddings with this structure come from Matryoshka learning and are called Matryoshka embeddings, and any Voyage AI model supporting multiple output dimensions produces them.